**Finding the text inside a Claude Agent SDK stream**

Once partial messages are on, the Claude Agent SDK mixes raw stream events with its regular messages, and only some of those events carry text. Getting to the words means narrowing down in stages. Filter for stream events, pull out each one's `event` field, and inspect the `type` there. Text lives in `content_block_delta` events whose `delta.type` equals `text_delta`. The TypeScript version of the nested checks:

```typescript
if (message.type === "stream_event") {
  const event = message.event;
  if (event.type === "content_block_delta") {
    if (event.delta.type === "text_delta") {
      process.stdout.write(event.delta.text);
    }
  }
}
```